**Two different Claude API failures gave me the same `error.type`. Is there anything more specific I can branch on?**

Sometimes. One `type` can cover several causes, and some Claude API errors add an error code that names exactly one of them. You find it at `error.details.error_code` in the JSON body. One example is `enforced_spend_limit_reached`, which the Messages API attaches to a 429 `rate_limit_error` caused by the monthly spend cap.

Not every error has a code, and the set of codes can grow. When the code is missing or your handler doesn't recognize it, fall back to the error's `type` or the HTTP status. The API reference lists all the codes under `ErrorDetails`.